Halfway through setup, a developer at a corporate travel-booking tool has to tell the admin which Anthropic organization to sign in to. The company has three, and the developer's instinct is to pick any and fix it afterward. The goal is to stop retention of agency clients' requests on Amazon Bedrock.

Fixing it afterward isn't self-service, since you can't unlink an AWS account yourself. When linking an AWS account to offer zero data retention (ZDR) to end customers on Amazon Bedrock, use the organization on the Claude API that holds your user profiles. Those are the profiles whose IDs are sent on requests for the end customers you offer ZDR to.

One case follows a different path. If the user profiles are on Claude Platform on AWS, ask the Anthropic account team how to get ZDR.